**Why the latest title or tag takes effect**

If a user retitles a conversation twice, or switches its label from `"needs-review"` to `"archived"`, the newer value is the one that shows. This follows from how the Claude Agent SDK for Python stores such changes: each one is appended to the transcript as a metadata entry, an inexpensive operation, and the last entry takes precedence. The two functions built this way are `rename_session()` for titles and `tag_session()` for tags, both available since v0.1.51.

```python
tag_session(session_id, "needs-review", directory=project_dir)
tag_session(session_id, "archived", directory=project_dir)
```

The session's tag is now `"archived"`.